Volunteers at a public library run a small Python service that asks Claude to suggest books. One of them has a free Saturday to move the Anthropic Python SDK from 0.x to 1.x, and he wants one place that shows what to type and what to rewrite.

That place is the upgrade guide, `MIGRATION.md`, in the `anthropic-sdk-python` repository:

`https://github.com/anthropics/anthropic-sdk-python/blob/main/MIGRATION.md`

It answers three questions. The breaking changes come with before/after code, so he can match the "before" form against the library's service and apply the "after" form. The new minimum Python version tells him whether the library's machine qualifies for 1.x. The upgrade command is what he runs to move the package. This guide is the authoritative change list for the 0.x to 1.x upgrade, so he takes each detail from it directly.